**Q: My thread list for one Claude Managed Agents session shows well over 25 unarchived entries. Wasn't 25 supposed to be the ceiling?**

The limit in the Managed Agents beta is 25 child threads at a time, and three kinds of thread sit outside it:

1. The primary thread, which appears in the full list with a null `parent_thread_id`.
2. Advisor consultation threads.
3. Threads that belong to a workflow run, identifiable by a non-null `workflow_run_id`.

A session that consults advisors or runs workflows can therefore list more than 25 threads without breaking the rule. To see how close you are to the limit, set those three kinds aside and count the remaining child threads that aren't archived. Include the idle ones, because an idle thread keeps its place until it is archived.